**Q: Two cases I'm unsure about with preserved thinking: a reminder that matters for just one turn, and text my user types while Claude is busy calling tools. Are both ordinary system messages?**

Neither one is. On Claude API models with preserved thinking, such as Claude Mythos 5.2, an ordinary `role: "system"` message has to stay in the conversation, because deleting or rewording it invalidates the thinking after it. That makes it a poor fit for a temporary nudge. For a reminder meant for a single turn, send a system message that clears itself.

Words your user types during a tool loop are handled differently. Add them to the user message. Claude treats system messages as coming from the operator, and these words come from the user.